**Wanting both continuation and a backup for refusals**

Omar's content platform already hands refused requests to a backup model through `betaRefusalFallbackMiddleware`. He now wants long replies that get cut off to continue automatically, and he plans to list a second middleware beside the first.

That pairing is not available. In the Anthropic TypeScript SDK, the beta `betaAutoResumeMiddleware`, which resumes turns that stop at `max_tokens`, the server timeout or `pause_turn`, cannot be combined with `betaRefusalFallbackMiddleware`.

To handle refusals while auto-resume is on, Omar removes the refusal middleware and uses the `fallbacks` request param, where it is available. His client keeps only the resume middleware:

```ts
import Anthropic, { betaAutoResumeMiddleware } from '@anthropic-ai/sdk';

const client = new Anthropic({ middleware: [betaAutoResumeMiddleware({ maxResumes: 3 })] });
```

This design has one limit that he must plan for: fallbacks are not tried once a turn resumes.